Aisha added a variable to her repository's shared Claude Code configuration. The JSON is valid and the name is spelled correctly, yet nothing changes for anyone on her team.

The likely cause is a restriction on the `env` key. Project settings (`.claude/settings.json`) and local settings (`.claude/settings.local.json`) can't set variables that a checked-out repository shouldn't control. Claude Code drops each one, apart from a few values that turn telemetry off, and logs a warning. Aisha can see that warning by starting Claude Code this way:

```bash
claude --debug
```

If her variable appears there, it has to move. She has three places to choose from: her shell, her user settings in `~/.claude/settings.json`, or managed settings, which her organization deploys. Moving it from the project file to the local file doesn't help, because both files are under the same restriction.